**How to send a first message to Claude with the `ant` CLI**

These steps assume that the Anthropic CLI (`ant`) is installed and has a credential, such as `ANTHROPIC_API_KEY`.

1. Find out what is available. `ant --help` shows the resources. For the flags of one command, put `--help` after it:

```sh
ant --help
ant messages create --help
```

2. Send the message. The `messages create` command takes the model ID, a `--max-tokens` value and a `--message` holding the role and content:

```sh
ant messages create --model claude-opus-5-6 --max-tokens 1024 --message '{role: user, content: "Hello"}'
```

3. Choose how the response prints. Without `--format`, the setting is `auto`, which gives indented JSON. The flag's other values are `json`, `jsonl`, `yaml`, `pretty`, `raw` and `explore`, the last being an interactive terminal interface (TUI).

4. Point the call at a different API host if you need one. The global `--base-url` flag replaces the host that `ant` talks to.

5. Watch the HTTP traffic when a call misbehaves. Adding `--debug` writes requests and responses to stderr:

```sh
ant messages create --model claude-opus-5-6 --max-tokens 1024 \
  --message '{role: user, content: "Hello"}' --debug
```

Read that output before you paste it anywhere. The CLI hides a fixed set of request headers only: `Authorization`, `X-Api-Key`, `Cookie` and a few others. Your prompt appears in full because request and response bodies aren't redacted, and neither are response headers or any request header outside that fixed set.